**Dashboard tools in the Smartsheet connector**

The Smartsheet connector for Claude reaches Smartsheet dashboards through two tools. `list_dashboards` lists dashboards, and `get_dashboard` retrieves one. They are the only tools on the connector's Claude marketplace page that have "dashboard" in their names, and they sit in the same list as the connector's tools for rows, columns, workspaces, comments and discussions.